Three needs lead a user of Anthropic's product-management plugin to the same file. Someone may come across a placeholder that they do not recognize, may want to verify which tools are connected, or may be looking for an alternative tool in a connector category such as chat, design or product analytics. In each case the plugin's README sends them to `CONNECTORS.md`.